Dmitri, a help desk technician, gets a ticket from a user who undid her copy of claude.ai history in Claude Desktop on third-party (3P), yet Claude still recalls details that came with it.

Undoing a claude.ai import means clicking **Remove** under **Import history** in **Settings > Import & export**, an action that can't be undone. It leaves imported memory outside projects in place, and those notes stay until the user deletes them. That explains the ticket.

Project notes depend on the version. In Claude Desktop 20.24353.0 or later, **Remove** deletes a project's notes along with the project, although it keeps a project in which the user started a chat, a task, or a Code session. On earlier versions the order matters: anyone who wants a project's notes gone should delete them before removing the import, because the app no longer shows them afterward.